**Keeping an identity permission from being reused elsewhere**

The developer of a camera-rental booking assistant must let its role request identity tokens from AWS, but doesn't want the role's own scripts minting tokens for arbitrary destinations.

A custom IAM policy for Claude Platform on AWS can separate the two required STS actions. `sts:TagGetWebIdentityToken` is allowed on `"*"` with no condition. `sts:GetWebIdentityToken` gets its own Allow with two conditions: `aws:CalledViaLast` must be the platform's gateway, and `sts:IdentityTokenAudience` must match one of Anthropic's two audiences.

```json
[
  {
    "Effect": "Allow",
    "Action": "sts:TagGetWebIdentityToken",
    "Resource": "*"
  },
  {
    "Effect": "Allow",
    "Action": "sts:GetWebIdentityToken",
    "Resource": "*",
    "Condition": {
      "ForAnyValue:StringEquals": {
        "sts:IdentityTokenAudience": [
          "https://api.anthropic.com",
          "https://platform.claude.com"
        ]
      },
      "StringEquals": {
        "aws:CalledViaLast": "aws-external-anthropic.amazonaws.com"
      }
    }
  }
]
```

With these statements in the policy, the token request succeeds only when the gateway makes it for Anthropic.